**Superpowers: a skills library for Claude Code**

Superpowers is a plugin in the Claude marketplace. Its listing summarizes it in one line: "Core skills library for Claude Code: TDD, debugging, collaboration patterns, and proven techniques". TDD stands for test-driven development, a way of working in which tests come before the code that they check. The longer description in the listing calls Superpowers a comprehensive skills framework that teaches Claude structured software development methodologies. The same listing showed an install count of 1,009,371.

The framework is made up of skills, which the listing describes as composable. They cover five areas:

1. Test-driven development.
2. Systematic debugging.
3. Brainstorming.
4. Subagent-driven development with built-in code review.
5. The authoring of new skills.

Four of these areas concern the work of developing software, while the fifth concerns skills themselves, since it gives users the ability to write new ones.

According to the listing, the plugin enforces disciplined practices, and test-driven development shows what that means. Superpowers runs TDD in cycles known as "red-green-refactor", and the rule that it enforces is one of order: tests must fail before the implementation is written. A developer working under this rule starts from a failing test, and the code that implements the behavior comes only after that failure.